An operations lead lets colleagues query server logs through a Rust chatbot backed by an MCP server. She wants a ceiling on how many rounds of lookups one question can trigger, and she wants users to be told when an answer was cut short.

The Rust client in the Model Context Protocol "Build an MCP client" tutorial (docs version 2026-07-28) bounds its tool-use loop with `for _ in 0..MAX_TOOL_TURNS`. Once the cap is reached, the text of the last reply is kept. If that reply contains a `tool_use` block, meaning Claude requested more tools, `wants_tools` becomes true, those tools are not run, and a note is added:

```rust
if wants_tools {
    final_text.push(format!("[Stopped after {MAX_TOOL_TURNS} tool-use turns]"));
}
```

A last reply without tool requests gets no note, and its text is returned with the rest.